**Briefing: Fiona Fung on measuring change and choosing where to begin**

Fiona Fung, Director of Engineering for Claude Code and Claude Cowork, spoke at Code w/ Claude SF 2026 about running an AI-native engineering org. She described how her team's processes and structure changed once agentic coding became its default way of working.

*What to track.* Fung named three numbers for engineering leaders to follow as they roll out changes: onboarding ramp time going down, PR (pull request) cycle time going down, and Claude-assisted commits going up. On her own team, she said, every commit is Claude-assisted by default.

*The caution on the third number.* Leaders who watch Claude-assisted commits rise should not mistake throughput for success, Fung warned. In her words, "Throughput is one metric, but the real metric is measuring the thing you're trying to solve." She added that throughput can help a team solve problems faster when the right alignment is in place.

*Where to begin.* The one piece of advice Fung most wanted leaders to keep was to pick the team's noisiest workflow. She offered three ways to recognize it: it could be the most expensive workflow, the one the leader might be dreading, or the one the team doesn't look forward to. Two questions follow in order. The first is whether the workflow is still serving its purpose. The second, asked if the answer is yes, is whether it can be automated.

*Her closing request.* Fung ended the talk by asking leaders to name one piece of their engineering workflow that they might consider automating or even dropping altogether.